Fine-grained tool streaming targets latency on Claude's tool calls. In a Messages API stream, the input that Claude writes for a tool is JSON. With fine-grained tool streaming, that tool input JSON is streamed with no server-side buffering, which lowers latency. The feature changes nothing about the recovery rule for interrupted streams: a `tool_use` block still cannot be partially recovered.